**`find` in the browser use tool**

`find` is a page-reading member of `browser_toolset_20260801`, the Claude API's browser use toolset, and your application executes it against its own browser. It takes a `query`, a natural-language description such as `"search field"` or `"add to cart button"`, plus an optional `tab_id`. The result lists up to 20 matching elements in the tagged format that `read_page` uses for the accessibility tree, where each element carries a reference such as `[ref_2]`.

```json
{ "query": "search field" }
```